**Coupler.io in the Claude Plugin Marketplace**

Coupler.io appears in the Claude plugin marketplace on claude.com with a one-line description: "Connect data from hundreds of data sources and apps to analyze it with Claude." In that arrangement, Coupler.io provides the connection to the data, and Claude is where the analysis takes place. The listing page carries an "Add to Claude" link.

The first key feature in the listing concerns how a person asks for analysis. It says users can analyze data in natural language, meaning ordinary written questions, without SQL (a language for querying databases) or coding skills. A user connects to what the listing counts as hundreds of data flows and dashboards, then gets answers by asking in the way one would ask a colleague.

A second feature concerns freshness. According to the listing, Coupler.io keeps the data up to date on a schedule, and the user is the one who creates that schedule. The stated result is that Claude can deliver on-demand reports and insights whenever the user needs them. The two halves of this claim run on different clocks: the data refresh follows the schedule, while the reports come on request.

The listing also names the four tools that come with Coupler.io:

- `get-data`
- `get-schema`
- `list-dataflows`
- `get-dataflow`

Three of the names begin with `get-` and one begins with `list-`. Two of them refer to data flows, with the plural form in `list-dataflows` and the singular form in `get-dataflow`.